`references/audit.md`, part of the `eval-audit-and-sweep` skill from Anthropic's "Picking the Right Model" workshop, is a framework-agnostic checklist of common "gotchas" in LLM evals. It covers four areas: task design, harness design, metrics hygiene, and grader design, which includes LLM-judge biases. The workshop README says these problems quietly erode an eval's ability to give a high-signal verdict on which model is actually better for a use case.